**Q: A teammate wants to request every Zoom scope up front in case we need them later. I think we should ask for the minimum. Am I being overcautious?**

No, your approach matches the stated best practice. The authentication-flows guide in the partner-built Zoom plugin, in Anthropic's knowledge-work-plugins repository, says to request only the Zoom OAuth scopes (the named permissions, such as `meeting:read`) that the app needs. It gives two reasons: fewer scopes mean less user friction, and they mean faster app approval. If the app only reads meeting data, for instance, `meeting:read` covers that, and `recording:write` or `webinar:write` can stay off the request.